**Write actions on FedRAMP or GovCloud deployments of the Microsoft 365 connector**

On a FedRAMP or GovCloud deployment of Claude Desktop on 3P, questions about write actions through the remote Microsoft 365 connector go to the organization's Anthropic representative. These deployments run with their own connector app ID and their own hostname. The standard ways of deciding who gets write actions, such as revoking write scopes for the tenant or granting them to single users, are defined for one connector service: the one at `microsoft365.mcp.claude.com`.